An archived Managed Agents deployment still reports `active`, so status alone does not show whether it has been archived. In Anthropic's sample reply, `"status": "active"` sits beside `"archived_at": null` and `"paused_reason": null`, which describes an active, unarchived deployment. The same reply has `"resources": []`, `"metadata": {}` and `"async_tools": {"type": "disabled"}`. It is the example 200 response of Create Deployment (`POST /v1/deployments`), a beta endpoint of the Claude API.